The file `ai-companion.md` is a reference in the rest-api skill of the Zoom plugin, which sits under `partner-built/zoom-plugin` in Anthropic's knowledge-work-plugins GitHub repository. It describes itself as the "Authoritative endpoint inventory for AI Companion," meaning the list of operations in the Zoom AI Companion API. Its content mirrors the official Zoom API Hub OpenAPI document for that product area, and the methods and paths it lists are generated from the API Hub `paths` object.